Spotting patterns across workouts and showing a physical therapist how things are going both call for a structured log. A useful one records dates, sets and reps per exercise, pain before and after rated from 1 to 10, notes and modifications, with a separate sheet summarizing weekly totals and trends. After creating an exercise routine, Claude can produce that log as an Excel spreadsheet when the user asks for a progress tracker in the same conversation.